**Q: How do I download a Claude-generated file through the Compliance API?**

Call the "Download a Claude-generated file" endpoint of the Claude Compliance API:

```
GET /v1/compliance/apps/chats/generated-files/{claude_gen_file_id}/content
```

This request downloads the binary content of a file the assistant created via tool use. The path parameter `claude_gen_file_id` identifies which generated file you want. The `/content` suffix is what makes the call a download. The same path without that suffix is a separate endpoint that returns only metadata about the file, such as its display name and MIME type, and none of its bytes.